Copying a colleague's finished configuration seemed like the quick way for a solar-panel installer's developer to bring up another Argo CD deployment, but a finished configuration differs from a first-run one in a single switch.

In the Claude Enterprise MCP tunnel chart, that switch is `setup.skip`, which concerns the setup component that prepares certificates. If reused values contain `setup.skip: true`, it has to be changed to `false` for the initial sync.

With the **Your own CA** option, where the team supplies the certificate authority (CA), the switch is flipped once the first sync is done. The developer sets it under `helm.valuesObject` and syncs a second time:

```yaml
setup:
  skip: true
```

Omitting that step carries a risk: later setup runs on Argo CD can hand running pods a certificate that the tunnel doesn't trust. The deployment is ready to continue when the pods are Ready.